**Q: We're scoping a brand-new MCP server and my teammate wants to build on Roots, Sampling and Logging because "they're core MCP." Is that still sound advice?**

That advice is out of date for new work. Revision 2026-07-28 of the Model Context Protocol (MCP) specification deprecated all three features, Roots, Sampling and Logging, through SEP-2577. Deprecated here means that they are still in the specification but scheduled for removal. Code that already relies on them does not break right away, because the three features remain fully functional during the deprecation window. New implementations such as your server, however, should not add support for any of them.